**Entra ID sign-in missing in Claude Code on Microsoft Foundry**

Whether Claude Code offers and uses in-app Entra ID sign-in depends on the computer's managed settings and on the Enterprise Admin Console field **Azure AI Foundry base URL**. Three variables block the sign-in only while that field is blank: `AZURE_CLIENT_ID`, `AZURE_AUTHORITY_HOST`, and `AZURE_TOKEN_CREDENTIALS`. Eleven others block it when the field is blank, and keep the console connection unused when it is filled in: `ANTHROPIC_FOUNDRY_API_KEY`, `ANTHROPIC_FOUNDRY_AUTH_TOKEN`, `AZURE_CLIENT_SECRET`, `AZURE_CLIENT_CERTIFICATE_PATH`, `AZURE_FEDERATED_TOKEN_FILE`, `AZURE_PASSWORD`, `AZURE_CONFIG_DIR`, `AZD_CONFIG_DIR`, `IDENTITY_ENDPOINT`, `MSI_ENDPOINT`, and `AZURE_POD_IDENTITY_AUTHORITY_HOST`.